**Working out whether a server is old or new**

Chen's code editor plugin connects to many Model Context Protocol (MCP) servers, some launched locally and some remote. Users must tick a box saying whether each server is "old" or "new", and they often get it wrong.

MCP revision `2026-07-28` lets the client detect this. A server's era is modern (per-request metadata, `2026-07-28` and later) or legacy (`initialize` handshake, `2025-11-25` and earlier). The detection method depends on the transport:

- **stdio:** probe with `server/discover`, and fall back on any error that is not a recognized modern error.
- **Streamable HTTP:** attempt a modern request, and inspect the body of a `400 Bad Request` before falling back.

Falling back means using `initialize`. On HTTP, the status code alone does not settle the matter, because the body may hold a modern error such as `UnsupportedProtocolVersionError`. Chen writes one detection path per transport and removes the checkbox.